Sales reps build pitch decks by chatting with an agent. When one types "cancel", the developer wants work on the slides to end immediately, and often the rep then has a new direction in mind.

In Claude Managed Agents, a "stop", "nevermind" or "cancel" command maps to a single call in the TypeScript SDK:

```ts
await client.beta.sessions.events.send(sessionId, {
  events: [{ type: 'user.interrupt' }],
});
```

The agent stops mid-task. It does not see the interrupt as a message, so it learns nothing about why it was halted or what the rep would prefer. Redirecting it takes a follow-up `user` event, such as a `user.message` asking for a five-slide version aimed at retailers. If the session is paused at its budget when the interrupt arrives, the event does nothing.